Four limits decide whether the Claude plugin directory's developer portal will validate a repository at all: less than 50 MiB for the archive GitHub makes, less than 256 MiB unpacked, fewer than 10,000 files and folders, and less than 5 MiB for each file in the plugin folder (where `.claude-plugin/plugin.json` is). A plugin that passes them can still be held for a reviewer under the stricter file limits on the plugin folder. Missing any of the four halts validation with **Repository too large to validate**.